An `Image` element in a Claude Code mod normally draws a PNG or raw pixels in a supported terminal, but two kinds of session always get its `alt` text instead. One is a session running inside GNU screen, in any terminal. The other is every background session, whatever terminal it's attached from. Using kitty, Ghostty or iTerm2 doesn't change the result in either case.